**How Vapi chose a model for a tool-calling agent**

Vapi, a voice agent platform, needed a model for Composer, its AI agent that builds voice agents from natural-language requests by calling tools. Its method, as reported in Claude's case study of the company, had four parts.

1. **Test in production.** Vapi ran experiments across Claude Opus, Sonnet and Haiku alongside models from other providers. The case study names these model families without version numbers.
2. **Split real traffic.** Feature flags divided live traffic between the models.
3. **Measure tools and users.** The team tracked tool success rate, error classes and user-level outcomes.
4. **Rank the criteria.** Function-calling reliability, output consistency under tool orchestration and latency mattered most. Cost counted only once those three were satisfied.

Two Vapi leaders described what they found. CEO Jordan Dearsley said: "Claude's function-calling behavior under the kinds of agentic workloads Composer runs is meaningfully more reliable than alternatives we have tested." His examples were updating an assistant's prompt, adding a new squad member, running a simulation and pulling a call log, where he said Claude got the schema right on the first try more consistently.

Dev Seth, Manager, Product Engineering, focused on long sequences of calls. "The accuracy gap between Claude and the other models we tested widens with chain length and tool specialization," he said, adding that Claude got the full chain right far more often. Both statements are Vapi's judgments about Composer's workload.

Vapi's customers make a separate model choice for their own voice agents. They can select Claude Sonnet or Opus as the intelligence layer, through either the direct Anthropic API or Amazon Bedrock. The case study placed Claude among the most heavily used models across Vapi's enterprise customer base.